The domain allowlist of a Zoom App determines which URLs the Zoom client will load: only those from domains on the list. A Zoom App is a web application displayed in the client's embedded browser. The architecture guide in the Zoom plugin's zoom-apps-sdk skill warns that without the allowlist configured, that embedded browser shows a blank panel with no error.